Yasmin's Python script asks an agent to read a C file and draft an analysis, and then it makes a fresh call with follow-up answers from a colleague. To give that second call any context, she pastes the whole file into the prompt again. The Claude Agent SDK has a better fit: `ClaudeSDKClient`, which holds several turns in one session. A later turn can see an earlier turn's tool results, so the source doesn't need to be re-sent. The April 2026 Claude Cookbook vulnerability detection agent runs its threat-model bootstrap and owner interview in a single session for this reason, since the interview turn sees what the bootstrap read with `Read`. The session opens like this, where `tm_options` is a `ClaudeAgentOptions` object:

```python
async with ClaudeSDKClient(options=tm_options) as tm_agent:
    ...
```

Yasmin runs both turns inside that block and reads each reply with `receive_response()`.